Showing how a company's growth compares with the broader economy takes two kinds of data: internal revenue numbers scattered across board decks, and outside figures such as GDP growth and inflation from the economic data site FRED. Both can be gathered in the same conversation with Claude Cowork. It reads the files in local folders, retrieves the live web data, and merges the two into a single output, such as one comparison chart.